# Lesson: who decides whether Claude accepts an image link

Two parties determine whether a URL-hosted image reaches Claude through the Messages API: the developer who writes the request and the admin who configures the organization.

**The developer's part.** An image travels in an `image` content block, and the block's source type says where the data comes from. For a picture hosted online, the developer uses `url` where an embedded image would use `base64`. This choice is not offered on Amazon Bedrock or Claude Models on Google Cloud (Google managed), which take base64-encoded sources only.

**The admin's part.** The Claude Console has a **Capabilities** page at platform.claude.com/settings/capabilities. One of its settings, **Allow images and PDFs by URL**, starts out enabled, so links work until an organization admin disables it. Flipping it may need as long as an hour to take effect. Only three platforms have the setting: the Claude API, Claude Platform on AWS, and Claude Models on Google Cloud (Anthropic managed).

**When the two disagree.** If the developer sends an image or PDF by `url` while the admin has the setting disabled, the Messages API request fails with `organization_media_urls_disabled`. The developer can resend the same file as base64 data or as a `file_id`, the identifier that the Files API returns after an upload. Both routes continue to work with the setting off.

**What the setting does not govern.** Web search, web fetch and the MCP connector are controlled elsewhere on the same **Capabilities** page, each by its own setting. An admin who wants to change web fetch must change the web fetch setting, because **Allow images and PDFs by URL** covers only image and PDF sources of type `url`.